**TLS failures from inside a self-hosted sandbox on Kubernetes**

If a program running in one of the images of the Kubernetes recipe for Claude Managed Agents self-hosted sandboxes cannot reach a service over TLS, the root of that service's certificate chain is worth checking. For a program that relies on the image's trust store, the connection fails when the chain's only ending is a root the store lacks. Four roots are left out of both images: AAA Certificate Services, emSign Root CA - C1, emSign ECC Root CA - C3 and emSign ECC Root CA - G3.